Adopting a memory that already exists in a memory store requires two identifiers, the store's (`memstore_...`) and the memory's own (`mem_...`). The Anthropic Terraform provider expects them as one composite value, `<memory_store_id>/<memory_id>`. That value is passed to the import command together with the address of an `anthropic_beta_memory` resource:

```shell
terraform import anthropic_beta_memory.example_beta_memory '<memory_store_id>/<memory_id>'
```